MCP tools that return images behave differently on Claude deployments hosted on Azure in Microsoft Foundry: the deployment substitutes text for each image. No error accompanies the substitution. That sets it apart from other features missing on Azure hosting, such as code execution and the Files API, which fail visibly with a `400 Bad Request` error.